When should a running conversation on Claude Sonnet 4.6 get its fixed thinking budget back after a trial of adaptive thinking? The change belongs between turns. Plan for the following Claude API request to miss the prompt cache, as the cached prompt includes the thinking settings that just changed. Claude Opus 4.6 follows the same procedure. This step, putting `budget_tokens` back with `thinking.type` set to `"enabled"`, is the rollback to extended thinking. It returns the application to a deprecated setting, and it is unavailable on Claude 4.7 and later models.